Custom tool names in Claude Managed Agents (beta), set in the `name` field of a `custom` entry, are built from letters, digits, underscores, and hyphens, and run from 1 to 128 characters. An MCP server's tool called `tickets.search` or `search tickets` falls outside that alphabet, so it needs a replacement such as `tickets_search` before it is declared. A name with valid characters can still fail on its opening: `mcp__` and `ant__` are reserved prefixes, which rules out something like `mcp__tickets_search`.